**What the terminated event does and doesn't report in a workflow run**

`session.thread_status_terminated`, read on the primary thread's stream, is the completion signal for a thread in a Claude Managed Agents (beta) workflow run, in which the server executes a program written by the primary thread's agent. It tells you that the thread is done and nothing about its output. The result that the thread returned to the workflow is not recorded by any event, so a client should not wait for one to arrive.